A team building a purchase-order parser wants Claude Fable 5.2 to return JSON that always matches a schema. Their Claude organization is already set up with customer-managed encryption keys (CMEK). A developer copies in request code from another project that sets `output_config.format` and marks each tool `strict: true`.

Those two settings are the two forms of structured outputs: `output_config.format` for JSON outputs and `strict: true` for strict tool use. In an organization with CMEK, neither form is available for Claude Fable 5.2 or Claude Mythos 5.2. The same limit applies to Claude Fable 5.1.

The team should remove `strict: true` and `output_config.format` from its requests and validate the output in its own code. For the parser, that means checking the returned JSON and any tool inputs against the purchase-order schema before saving them.